Prompt injection and privilege abuse call for layered controls, with checked permissions and bounded environments as two examples. The layers map onto three parts of an AI agent's defense: external checks that examine what goes in and what comes out, an environment that imposes a hard ceiling, and the probabilistic model sitting inside that environment. This framing comes from Anthropic's guide for leaders scaling Claude Code, "The enterprise guide to securing coding agents," dated November 23, 2026.